Amara's Claude Code conversations rarely get enormous, but she would like the medium-sized ones summarized during long breaks too. She guesses at a cutoff of 50,000 tokens.

The cutoff is the environment variable `CLAUDE_CODE_IDLE_COMPACT_MIN_TOKENS`. It sets how many tokens a conversation's context must reach before idle compaction, the summarizing of a conversation you've stepped away from, applies. The default is 200,000, and the value must be a positive whole number. Her guess is too low: anything below `100000` is raised to `100000`, the lowest threshold. She can set that floor in `settings.json`:

```json
{
  "env": {
    "CLAUDE_CODE_IDLE_COMPACT_MIN_TOKENS": "100000"
  }
}
```

The other conditions still apply, including `autoCompactEnabled` being on, the one-hour prompt cache TTL, and about an hour idle with the computer awake.